# Glossary of message thread helper terms

A **message thread** (beta, header `message-threads-2026-08-12`) keeps a Claude Messages API conversation on the server briefly, so later requests carry only new messages. The **thread helper** is the SDK object that manages one for you. It ships in Python `anthropic` 2.2.0, TypeScript `@anthropic-ai/sdk` 1.2.0, Go v2.2.0, Java 3.2.0, C# 13.2.0, PHP 1.2.0, Ruby 2.2.0 and later releases.

**`append`, `update`, `fork`, `params`.** These are the helper's members beyond its send method. The helper can also stream a turn, produce structured output and run a tool runner on the thread.

**`continue_unthreaded`.** This creation-time setting lets the helper give up on threading. It drops `thread` from the current turn and all later turns after a `thread_unsupported_request` error, or when the continue request directly after a replay gets `thread_not_found` again, the sign of a conversation that the API can't store.

**`fork`.** A fork starts a new thread and sends the whole conversation in a new create request. Its `thinking` and `redacted_thinking` blocks come along, and forking offers no way to shed them.

**`params`.** This is the other starting point for a new thread, and it also uploads the whole conversation. Choose it when the thinking blocks must go: remove them from `messages`, then create the thread. That matters when `system` or `tools` change on Claude Fable 5.2, Claude Mythos 5.2, Claude Fable 5.1, Claude Mythos 5.1, Claude Opus 5.6, Claude Opus 5.5, Claude Sonnet 5.6, Claude Sonnet 5.5 or Claude Haiku 5.5, where the change invalidates those blocks and can cause a 400.

**`update`.** After a thread's first response, the helper refuses a turn with different `system` or `tools`. A fork accepts new values if you update it before its first turn.